A museum has its own Playwright setup for editing exhibit pages, and none of the provider-published drivers suit it. The developer wants `claude-opus-5` to steer that existing browser.

This is the advanced case of the SDK browser toolset, in beta for Python and TypeScript: writing a driver, the code that operates the browser. A driver is a subclass of `BetaAbstractBrowserToolset20260801`. Its members are the actions Claude can call, such as `navigate` or `screenshot`, and only the ones the museum's browser supports need overriding.

Each member is given the call context and a typed object holding that member's input:

```python
from anthropic.types.beta import BetaBrowserNavigateInput
```

TypeScript imports the input types from `@anthropic-ai/sdk/resources/beta`.

Before pointing the driver at anything but a throwaway browser, the developer should write a URL policy, since the SDK checks no URL without one, and use a profile signed in to no account they wouldn't hand to Claude.